# Translating documented commands for a `cma-onprem` cluster

Suppose an operator inherits a self-hosted Claude Managed Agents cluster on Kubernetes and finds objects called `cma-onprem`, while the documented commands say `cma-server`. The cluster was first installed at 0.15.0 or earlier, when `cma-onprem` was the name in use. Its server values file has `earlierNames: true`, which preserves the old object names through every upgrade.

Whenever a command names one of these objects, the operator substitutes the earlier name:

| A command that says | Refers to | Type instead |
| --- | --- | --- |
| `cma-server` | Server's Deployment and Service | `cma-onprem` |
| `cma-server-migrate` | Migration Job | `cma-onprem-migrate` |
| `cma-server-environment-<name>` | Each environment's Job | `cma-onprem-environment-<name>` |
| `cma-server-db` | Database password Secret | `cma-onprem-db` |
| `cma-server-upstream` | Inference provider credential Secret | `cma-onprem-upstream` |
| `cma-server-keys` | Server API key and encryption key Secret | `cma-onprem-server` |

A blanket find-and-replace of `cma-server` with `cma-onprem` goes wrong in three places. It turns `cma-server-keys` into the wrong Secret name, because the correct one is `cma-onprem-server`. It also rewrites the `cma-server` namespace and the `cma-server-image` image, and `earlierNames` affects neither of them.

The server values file is worth a second check if the cluster runs migrations under a separate database role. In that case `migrate.grantTo` must hold the role that the servers use, since they need privileges on new tables to start. That step recurs on every upgrade. Docker Compose deployments set `store.migrate_grant_to` in `compose.config.yaml` for the same purpose.